When the Inference hooks settings page of a Claude Enterprise organization shows a badge reading **Shadow mode — not blocking**, the AI security server's denials aren't being applied. To make them count, choose **Allow the request** or **Block the request** for **Mode**; enforcement resumes provided **Enforce verdicts** is on. Reaching the non-blocking state takes two steps in order: under **Failure handling**, pick **Shadow mode** for **Mode**, then switch on **Enforce verdicts** so that prompts flow to the server.